An empty signature, a generic 404 HTML page coming back from a join call, or a mixed-content or CORS block in the browser console each fails a fast test for a Zoom Meeting SDK integration. The passing results are JSON containing a signature, SDK errors a developer can act on, and a console free of obvious blocks of those kinds. The partner-built Zoom plugin in Anthropic's knowledge-work-plugins repository calls these tests quick probes in its Meeting SDK preflight runbook.